**Uncertainty in the cease-desist skill**

Intellectual property disputes turn on judgment calls, and the `/ip-legal:cease-desist` skill in Anthropic's claude-for-legal repository sets a rule for them. The skill belongs to the ip-legal plugin, where it drafts cease-and-desist (C&D) letters and triages incoming ones. Its rule follows `## Decision posture on subjective legal calls` in the practice profile, the configuration file that records the user's enforcement posture and approval matrix.

Five kinds of doubt are named: whether there is infringement, whether a mark is confusingly similar, whether a work is substantially similar, whether a claim is colorable, and whether sending is safe. When uncertain on any of these, Claude is told not to "silently decide it's fine." It is to flag the question for attorney review, surface the factors cutting both ways, and note the uncertainty. The skill gives its reason in one sentence: "Sending a C&D on an assumption is a one-way door; surfacing doubt is a two-way door."

Similar restraint applies to a letter that the user has received. The triage memo rates the assertion as substantial, debatable, weak or frivolous, but the skill describes that rating as a structured read for routing. A formal merit opinion lives with counsel. The law that the sender cites is flagged for the user, and the skill does not autonomously call a claim valid or invalid.

Legal authority on the user's own side is handled with equal caution. The skill does not research citations. A placeholder stays a placeholder unless the user provides authorities or a connected research tool returns them, because, in the skill's words, "Inventing cites is professional responsibility exposure."